**Q: My PR for anthropic-sdk-csharp changes some behavior and fixes a bug in logic that turns up in a few places. What will a reviewer be looking for?**

Three items from the Important list in REVIEW.md, the review instructions of anthropics/anthropic-sdk-csharp, apply. A reviewer reports a behavior change that still applies with the PR's feature switched off. A behavior change also needs a test that fails before the change and passes after it, and a change with no such test is reported. As for your bug, a fix made to one copy of logic that exists more than once is an Important finding, so correct every copy.